A QA engineer, Lev, is testing an MCP server that builds search indexes. He plans to check whether asking the server to keep a result for an hour, so it can be picked up later, makes the tool build a different or more thorough index.

According to SEP-1686 (Tasks), the Model Context Protocol proposal created 2025-10-20, it should not. Task information is orthogonal to request semantics. The task ID and the `keepAlive` duration, which is the retention time in milliseconds, affect only how the result is retrieved and retained. A `tools/call` request performs the same operation whether or not it includes task metadata. Lev can expect the same indexing work in both cases and point his new tests at retrieval and retention.

SEP-1686 captures the experimental tasks feature shipped in the `2025-11-25` specification and does not reflect later protocol changes.